Mei, a key-management administrator at an engineering consultancy, turns off the use of her firm's own encryption keys for a Google Cloud project that runs Claude on Google Cloud's Agent Platform. She wants to read the key-related part of the reply and record any key IDs that it lists.

She is calling the Claude API's beta Update Google-Managed Project Data Controls endpoint, where sending `"cmek": {"type": "disabled"}` turns the customer-managed encryption key control off and removes every region's key. In Anthropic's example response, the `cmek` object looks like this:

```json
"cmek": {
  "retired_keys": [
    {
      "expires_at": "2019-12-27T18:11:19.117Z",
      "external_key_id": "ekey_01SDCCSbTxrXDpWc1phhtcfK",
      "region": "us"
    }
  ],
  "type": "disabled"
}
```

Its `type` is shown as `"disabled"`, and `retired_keys` is an array. Each entry holds `expires_at`, an `external_key_id` (an External Key ID beginning with `ekey_`) and a `region` code such as `"us"`. Mei loops over `retired_keys` and notes all three values per entry.